Has an Organization Admin accepted the EFS and Enterprise Data Controls terms? Answer that before contacting your Anthropic account team about a workspace that isn't approved for External Storage (customer-owned storage in the Enterprise Frontier Safeguards beta). Once the team has the workspace approved, repeat the Admin API attach request. It can briefly be refused again while the new approval reaches the API; retry, and report it to the account team if refusals continue. The error code for this situation is `grant_required`.